Claude Tag administration, meaning the setup of Claude in a team's Slack channels, comes down to six decisions:

1. Where it lives: the paired workspace and its channels.
2. Who steers it.
3. What it can touch: repositories, credentials, connections and plugins, organized into access bundles scoped to different levels.
4. How it behaves.
5. What it remembers: channel and workspace memory that can be opened, edited and deleted.
6. What it costs: a monthly ceiling for the organization and a limit per channel.